**How does the DOCX skill have Claude check what a Word file actually looks like?**

It turns the document into images. The example DOCX skill in Anthropic's November 19, 2025 article "How to create Skills: Key steps, limitations, and examples" gives Claude a two-step process for visual analysis. (A skill is a set of custom instructions, written in a SKILL.md file, that extends Claude's capabilities for a specific task.) The Word file is first converted to PDF, and the PDF pages are then converted to JPEG images:

```bash
soffice --headless --convert-to pdf document.docx
pdftoppm -jpeg -r 150 document.pdf page
```

The second command writes image files with names like `page-1.jpg` and `page-2.jpg`.